The `scripts/` folder holds code that Claude runs while following a custom skill. It goes inside the skill's own folder, next to `SKILL.md`. A script can be written in any language available where the skill runs: in Claude Code that means whatever is installed on the machine, and in chat on claude.ai it means what the code-execution environment provides. In a plugin, the layout is:

```text
my-plugin/
└── skills/
    └── render-chart/
        ├── SKILL.md
        └── scripts/
            └── render.py
```